**The `url` field in `.claude/launch.json`**

`url` sets the address that the preview opens in the Code tab of Claude Desktop. Without it, the preview goes to `http://localhost:<port>`, where `<port>` is the entry's port. Add `url` to a configuration in `.claude/launch.json` when the server needs a different address. Common cases are servers that require local HTTPS, apps that use `*.localhost` subdomains, and apps that sign you in through a redirect. This configuration opens the preview over local HTTPS:

```json
{
  "version": "0.0.1",
  "configurations": [
    {
      "name": "my-app",
      "runtimeExecutable": "npm",
      "runtimeArgs": ["run", "dev"],
      "port": 8443,
      "url": "https://localhost:8443"
    }
  ]
}
```